`/hookify:list`, from the hookify plugin in Anthropic's claude-plugins-official repository, presents results in two layers. First comes a table headed "Configured Hookify Rules" with five columns: Name, Enabled, Event, Pattern and File. A total follows, split by state, as in the sample line `**Total**: 3 rules (2 enabled, 1 disabled)`. After the table, each rule gets a brief preview of its event, pattern, message, status and file path:

```
### warn-dangerous-rm
**Event**: bash
**Pattern**: `rm\s+-rf`
**Message**: "⚠️ **Dangerous rm command detected!** This command could delete..."

**Status**: ✅ Active
**File**: .claude/hookify.dangerous-rm.local.md
```